Is there a separate price, a different minimum token threshold or a wider search window when Claude picks the cache point instead of the developer? There is none. The rates, the minimum token thresholds, the context ordering requirements and the 20-block lookback window match those of `cache_control` markers placed on blocks by hand. The reason is that automatic caching, enabled by a top-level `cache_control` field in the Messages API, shares its underlying infrastructure with explicit cache breakpoints.